**I have a few Claude Code skills I only ever run by hand. Can I stop their descriptions from taking up context? One of them isn't mine, so I'd prefer not to touch its file.**

Yes, in both cases. By default, Claude Code loads each skill's description at session start, and it stays in every request. For a skill you wrote, set this in its frontmatter:

```yaml
disable-model-invocation: true
```

That keeps the description out of Claude's context, and nothing from the skill loads until you invoke it yourself with `/<name>`.

For the skill you didn't write, set `skillOverrides` in settings. It has the same effect on the description without any edit to the skill's file.